# Pre-launch checklist for a hand-written refusal retry

Work through this list before shipping code that retries refused Claude requests on a second model with fallback credit. The credit is a token, returned with a refusal, that lets the retry be billed as if the conversation had been on the second model from the start.

- [ ] **You need it at all.** Handling the token yourself matters only when you write the retry. Server-side fallback and client-side fallback apply the credit for you.
- [ ] **The calls go through the Messages API.** The feature is in beta on select models there, and Managed Agents doesn't offer it.
- [ ] **Both requests send the beta.** Put `fallback-credit-2026-07-01` on the first request and on the retry.
- [ ] **The token travels.** Copy `fallback_credit_token` from the refusal's `stop_details` onto the retry, and send it to a permitted fallback model within 5 minutes. Some refusals come without a token.
- [ ] **The request is replayed faithfully.** Prompt, tools and thinking blocks must be identical to those in the refused request, so reuse them rather than rebuilding them.
- [ ] **`fallbacks` is absent.** A retry that carries a credit token can't set that parameter too.
- [ ] **The caller is the same where identity matters.** Amazon Bedrock, including bedrock-runtime, and Claude Models on Google Cloud (Google managed) have no workspaces, and the token is bound to your caller identity.
- [ ] **A rejected token has a path.** The default result of a failing token is a 400 error with no answer, so the retry code must be ready for it.